Solve rates of 87.6% and 87.4% on Anthropic's SWE-bench Pro subset (not comparable to public leaderboard scores) came from two different setups, at $0.11 USD and $0.12 USD per solved task. The first was Claude Sonnet 5.5 at `high`, its default. The second was Claude Opus 5.5 at `low`, whose token prices, cache reads among them, are all double Sonnet 5.5's. The gap per solved task was only about 7%, and the scores sit inside run-to-run noise. When costing models on your own traffic, include a stronger model at lower effort.